Seven platform options offer document-backed answers from Claude at stable status. On the AWS side they are Amazon Bedrock, its bedrock-runtime variant and Claude Platform on AWS. Claude Models on Google Cloud counts twice, once Anthropic managed and once Google managed, and Microsoft Foundry and the Claude API complete the set. Zero data retention (ZDR) eligibility applies too, although Covered Models are subject to restrictions. The feature in question, which attaches exact supporting passages to Claude's claims, is citations.